"Put together the quarterly review the way we always do it" names no tools and lists no sequence, yet Anthropic presents it as a sufficient instruction for Claude Fable 5 in Claude Cowork. It works because the team's methods, for instance its way of building reports, formatting decks or running analyses, have been taught to Claude as skills. By Anthropic's account the model selects the appropriate skill when it is needed, so the user can leave both selection and order to it. The name Anthropic gives this practice is delegating the procedure.